Two colleagues on a payments team both lost Claude's follow-up on their pull requests. Elena had switched her session over to planning a refactor. Sam's session was running out of sight while he used his terminal for other work.

Each had a watch, Claude Code's ongoing work on a pull request, which starts after `/ship`'s review or when `/steward` is typed. The reasons in their `Stopped watching` lines call for different fixes.

Elena's reads `this session is in plan mode`. She leaves plan mode, then types the command that the line gives.

Sam's reads `this session runs in the background`. He opens a new terminal in the checkout that holds the pull request's branch and runs:

```
claude
```

In that new session, he types the command that his `Stopped watching` line gave.